`anthropic-java-bedrock`, `anthropic-java-vertex`, `anthropic-java-aws`, `anthropic-java-foundry`, `anthropic-java-google-cloud` and `anthropic-java-mcp` are companion artifacts of Anthropic's Java SDK. Each has a 3.0.0 release that goes with `com.anthropic:anthropic-java` 3.0.0, the first Java SDK version to use Claude API version `2026-10-21`. Raise the ones a project depends on to 3.0.0 in the same upgrade as the SDK. Amazon Bedrock calls to Claude models numbered 4.6 or lower should remain on the SDK version they use today.